Three points up: a pub-quiz app's new prompt beats the score measured last month. The app has Claude build a question bank first, and the eval scores games played from that bank.

Three points may mean nothing, since identical code commonly drifts by a few points between measurement days. When time or an environment change separates the baseline (the original run of the unmodified app) from a round, eval hill-climbing scores a no-change control alongside the candidate. The decision to keep the change is gated against that control, not against the stale baseline number. The question bank adds a condition. It is a stochastic build sitting between the lever, the prompt, and the score, so the control has to re-run the build too. Re-running only the scorer on last month's bank would not be a valid control.